"Make the timetable stop double-booking the science labs, and handle part-time teachers somehow." That is the whole brief that a secondary school gave its contract developer. With earlier models, he would spend days slicing such a problem into tiny, fully defined steps before delegating any of it.

Claude Fable 5 takes on problems that were too complex, long-running or ambiguous for prior models. When it gets a task harder than those models would receive, the recommended pattern has three parts: the model scopes the task, asks clarifying questions, and then carries it out. His prompt might read:

```text
Here is the brief and the current timetable code. Scope the work first. Ask me the clarifying questions you need answered. Then carry the task out.
```

He answers the questions, passing any about staffing rules to the school, and Claude Fable 5 proceeds to the build.